**Side by side: `static_bearer`, `mcp_oauth` and `wag` in Claude Managed Agents**

Of the two credential categories that Managed Agents vaults (beta) support, one is environment variables (`environment_variable`) and the other is MCP credentials, which come in three types. A vault is one end user's collection of credentials. Every MCP credential in it is keyed by `mcp_server_url`, and the token is injected automatically when the agent connects to a server at that URL while a session runs.

| | `static_bearer` | `mcp_oauth` | `wag` |
|---|---|---|---|
| Server it fits | Accepts a fixed bearer token | Uses OAuth 2.0 | OAuth-protected |
| What you store | `token` | `access_token`, optionally a `refresh` block | No token |

**`static_bearer`** covers API keys, personal access tokens and similar fixed values. It needs no refresh flow, so the Python call is short:

```python
bearer_credential = client.beta.vaults.credentials.create(
    vault_id=vault.id,
    display_name="Linear API key",
    auth={
        "type": "static_bearer",
        "mcp_server_url": "https://mcp.linear.app/mcp",
        "token": "lin_api_your_linear_key",
    },
)
```

**`mcp_oauth`** uses the same `client.beta.vaults.credentials.create` method. Its `auth` object carries `"type": "mcp_oauth"`, `mcp_server_url`, `access_token` and `expires_at`. Adding `refresh`, with `token_endpoint`, `client_id`, `scope`, `refresh_token` and `token_endpoint_auth` (for example `{"type": "client_secret_post", "client_secret": "abc123..."}`), makes Anthropic refresh the access token on your behalf when it expires. The `token_endpoint` value is fixed after creation.

**`wag`**, a workload authorization grant, differs in whose identity is used. The agent calls the OAuth-protected server as itself instead of as a user, and you supply no token for storage.